**Side by side: three Claude API requests and what code execution costs in each**

Code execution is the sandboxed container where Claude runs Python and Bash to crunch data, build charts and produce files. Its price in a given request depends on which other tools that request includes. Consider three requests from a market-tracking app.

| Request | Tools included | Code execution charge |
|---|---|---|
| A | Code execution only | Standard code execution pricing |
| B | `web_search_20260209` only | None beyond standard token costs |
| C | `web_fetch_20260209` plus `code_execution_20260120` | None beyond standard token costs |

**Request A** asks Claude to chart figures from an uploaded file. No qualifying web tool is present, so the usual pricing applies.

**Request B** never lists the code execution tool, yet code can still run. Web search and web fetch offer dynamic filtering, in which Claude trims results inside the code execution environment before they reach the context window. The API provisions that environment by itself whenever filtering runs, and it adds no charge.

**Request C** has Claude fetch a page and then compute growth rates with its own code. The waiver covers this directly run code just as it covers filtering. The version was picked deliberately: `web_search_20260209`, `web_fetch_20260209` and their later versions require `code_execution_20260120` or later as their code execution version.

The waiver holds per request and needs those web tool versions or newer ones. Data handling is a separate matter from price: code execution is not eligible for zero data retention, since container data is kept for up to 30 days.